Marta runs the help desk at a shipyard whose Ubuntu workstations can't reach `downloads.claude.ai`. Two engineers send her screenshots of different errors, and she wants to know what broke on each machine.

Both devices run the offline package of Claude Desktop on third-party (3P), the Linux `.deb` that has the VM workspace bundle and the Claude CLI binary built in. When a file in that package is damaged and the `disableAutoUpdates` setting is `true`, the wording of the message identifies the component:

- **Failed to start Claude's workspace**, followed by a message that begins **Claude couldn't install a file from its own package**, means that the damaged file belongs to the VM workspace bundle.
- A message that begins **Claude Code's files are missing or damaged** means that the damaged file belongs to the Claude CLI binary.

In both cases, Marta's fix is to reinstall the package and restart the app.